**We're on the Team plan, our code is on GitHub, and our org has Zero Data Retention. Can we use Claude Ship?**

No, because of the Zero Data Retention setting. Claude Ship, Anthropic's set of agents for automating GitHub pull requests, is available in beta to Claude Team and Claude Enterprise customers who use GitHub, so your plan and code host both qualify. Three kinds of organization are excluded, however: those with Zero Data Retention, those with the HIPAA configuration, and those with customer-managed encryption keys. An organization in any one of these groups cannot use Claude Ship.